**Filtering stats, checking updates and searching settings in Claude Code**

Switching statistics among Last 7 days, Last 30 days and All time became possible in Claude Code 2.1.6 by pressing `r` in `/stats`. To see the auto-update channel and which npm versions (stable/latest) were available, users of that release could open the new Updates section in `/doctor`. Narrowing down settings quickly was handled by the search that 2.1.6 added to `/config`.